Session creation without `initial_events` in Claude Managed Agents (beta) only registers the session. No work starts, and the sandbox, the container where the agent's tools execute, is not provisioned at that moment. It comes up later, when the session first needs it. The TypeScript call below omits `initial_events`, so its result is a registered session that is not yet working.

```ts
const session = await client.beta.sessions.create({
  agent: agent.id,
  environment_id: envId,
});
```